The `email` claim carries the readable address of a Google service account inside its identity token, and its absence is the most common Google Cloud-side reason that a Workload Identity Federation (WIF) exchange for a Claude API access token fails. Federation rules for Google Cloud should match on `email` along with `sub`. The metadata server includes the claim when the token is requested with `format=full`:

```text
GET http://metadata.google.internal/computeMetadata/v1/instance/service-accounts/default/identity?audience=https://api.anthropic.com&format=full
Metadata-Flavor: Google
```